The Bluefish plugin for Claude, which brings Bluefish marketing data into Claude, provides ten tools. Its Claude marketplace listing names them in alphabetical order:

- `ai_citations`
- `ai_sources`
- `brand_positioning_scores`
- `brand_safety_scores`
- `explain_concepts`
- `get_brand_account_config`
- `list_accounts`
- `list_job_dates`
- `search_concepts`
- `search_responses`

Bluefish is listed under the tagline "Agentic Marketing for the Fortune 500".